After a configuration edit, the self-hosted Claude Managed Agents server behind a real-estate listing tool won't start. The developer had added an explicit line to make sure session safety reviews were offered, plus a short retention period:

```
risk_detection:
  serve: true
  retention_age: 168h
```

Setting `risk_detection.serve: true` by hand makes the server strict about risk detection's requirements. It refuses to start in any of these cases:

1. `retention_age` is under `672h`.
2. The file has a `mail` section in which only one of `mail.username` and the password is set.
3. The server is set up for several tenants.

The first case applies here, since `168h` is below the minimum. Raising it to `672h` or more clears that condition. The developer should check the `mail` credentials and tenant setup too, then apply the change.